Sofia manages a small infrastructure team. One badly tuned alert rule keeps paging people for nothing, and some overnight alerts get no reply from anyone. She wants help with both without handing over control of the rules.

The alerts monitoring part of `incident-investigate`, a skill in Anthropic's claude-tag-oncall plugin for @Claude in Slack, covers these two cases. Where team policy allows, it drafts fixes for bad alert rules for a person. Claude produces the draft and a person takes it from there; the drafting depends on what the team's policy permits.

It also offers an optional scheduled morning review of alerts nobody answered. The review runs in the monitoring channel, the standing channel where the team's alerts land, and it is something Sofia's team chooses to schedule.